RUNBOOK.md is a file included with the zoom-video-sdk-flutter skill, which is part of the partner-built Zoom plugin in anthropics/knowledge-work-plugins and supports Flutter apps built on the Zoom Video SDK. Listed under Operations, it is described as a "5-minute preflight and debugging checklist." The skill also includes a Setup Guide, `examples/setup-guide.md`, that covers package setup and platform prerequisites.